`agent.to_dict().get("status")` reads an agent's status in the Python SDK after you pause it on a self-hosted Claude Managed Agents server. Repeat the check until `status.type` is `paused`. The loop below lists the agent's sessions, archived ones included, though only an administrator sees the complete set.

```python
client = Anthropic()

agent = client.beta.agents.retrieve("agent_local_011CYm1BLqPXpQRk5khsSXrs")
print(agent.to_dict().get("status"))

for session in client.beta.sessions.list(agent_id=agent.id, include_archived=True):
    print(session.id, session.environment_id, session.status)
```